**Q: `/code-review` is crawling on my huge pull request. I'm guessing that's expected rather than a bug?**

You guessed correctly. The README for Anthropic's Code Review Plugin covers this in its troubleshooting notes under "Review takes too long" and says slow agents are normal for large changes. The command runs 4 independent agents in parallel, which the README says is there to ensure thoroughness. If the wait is a problem, its suggestion is to consider splitting large pull requests into smaller ones.